**Q: My QuickBooks is on accrual basis. My understanding is that the tax-season-organizer skill flags this and leaves the choice of basis to my accountant. Is that accurate?**

That is accurate. In QuickBooks quarterly mode, the skill in Anthropic's small-business plugin handles the two accounting bases differently. If the user's QuickBooks is on cash basis, Claude uses that. If it is on accrual, the skill tells Claude to note the fact in the output, because the accountant should confirm which basis to use for estimated taxes. With your books, expect the quarterly profit and loss output to mention the accrual basis so your accountant can make that confirmation.